The dashboard design principles in the metrics-review skill of Anthropic's product-management plugin include "Context over numbers", which holds that a number without context is meaningless. A dashboard should therefore always show three things for a metric: the current value, a comparison (previous period, target, benchmark) and the trend direction. A separate principle, "Consistent time periods", asks for the same time period across all metrics on a dashboard, because mixing daily and monthly metrics creates confusion.